A game studio's data engineer notices that one bad query stops his whole script with a traceback, and the error message never reaches Claude, which could have used it to repair the SQL.

The `execute_sql_with_feedback` helper in the Claude Cookbook's Text to SQL guide (September 23, 2024) turns the exception into a return value. It wraps `run_sql`, the guide's function for executing a query on its SQLite database:

```python
def execute_sql_with_feedback(sql):
    try:
        result = run_sql(sql)
        return True, result, "Query executed successfully."
    except Exception as e:
        return False, None, str(e)
```

This Python function always returns three values: a success flag, the query result and a feedback string. On failure the result is `None` and the feedback is the error text. The guide's self-improvement loop, which retries failed queries, inserts that text into the next prompt so that Claude can correct the SQL.